**Does anything change once a computer use conversation has more than 20 screenshots?**

Yes. When a Claude API request contains more than 20 images, each image's width and height are held to a stricter limit. A screenshot size that was fine early in the agent loop might therefore not be fine later.

At 1920x1080 or smaller, screenshots fit the stricter limit and need no special handling. If yours exceed it, resize them before they are sent for the first time, rather than waiting for the count to climb. If your loop prunes, that is, removes older screenshots from the history, you can also handle oversized screenshots by pruning often enough that a request never holds more than 20 images.